A long-standing customer of a platform serving Claude on Amazon Bedrock asks for Enterprise Frontier Safeguards (EFS) and wants to keep the identity that Anthropic already knows them by. The platform skips creation and marks the current record as eligible. Replacing the record is discouraged and limited to once in any 30-day period. It also means onboarding again with a fresh record and a fresh Bedrock project, as a linked project can't be moved. The record in question is the user profile.